**What's the idiomatic way to print an inventory of everything stored in Claude's Files API? I'm writing a quick TypeScript maintenance script.**

Use a `for await` loop, JavaScript's syntax for asynchronous iteration, over `client.files.list()`. Each pass gives you one file object:

```typescript
import Anthropic from "@anthropic-ai/sdk";

const client = new Anthropic();

for await (const f of client.files.list()) {
  console.log(`${f.id}: ${f.filename} (${f.size_bytes} bytes)`);
}
```

The script prints one line per file, with its ID, name and size in bytes. Listing is a free operation. It requires `@anthropic-ai/sdk` 0.119.0 or later and no beta header, since the Files API is out of beta. Amazon Bedrock and Google Vertex AI don't have the Files API.